`POST /v1/organizations/tunnels/{tunnel_id}/certificates/{certificate_id}/archive`, the beta Claude Admin API endpoint that archives an MCP tunnel certificate, is deprecated and will be removed after a migration window. The reason is that `/v1/tunnels` on the Claude API supersedes it. Existing integrations continue to work during the window with the `mcp-tunnels-2026-05-19` beta header and the `org:manage_tunnels` scope, but code that depends on this route needs to move to `/v1/tunnels` before the removal.